**I need a test fixture for a failed scheduled trigger. Anyone have a realistic payload?**

Here is a failed deployment run from Claude Managed Agents (beta), the record written when a scheduled deployment couldn't start its session:

```json
{
  "type": "deployment_run",
  "id": "drun_01abc124",
  "deployment_id": "depl_01xyz",
  "trigger_context": { "type": "schedule", "scheduled_at": "2026-05-09T00:00:00Z" },
  "session_id": null,
  "error": {
    "type": "environment_archived_error",
    "message": "environment `env_01abc` is archived"
  },
  "agent": { "type": "agent", "id": "agent_01ghi789", "version": 3 },
  "created_at": "2026-05-09T00:00:01Z"
}
```

Your parser has to accept `null` for `session_id`, because no session was created. The `error` pairs a `type` with a `message`. `trigger_context` gives the scheduled time, `agent` records the agent's `type`, `id` and `version`, and `created_at` timestamps the run.